# Worked example: from a local plugin folder to a directory submission

A developer has built a plugin, a folder that packages a skill and an MCP connector entry, and has tested and validated it in Claude Code. The connector points at a remote MCP server that the developer's company runs. The goal is a listing in Anthropic's directory.

**Getting the files onto GitHub.** The directory reads plugins from repositories on github.com, so the developer creates an empty repository there. After clearing out system files such as `.DS_Store`, the developer opens a terminal inside the plugin folder and runs these commands, filling in the real owner, repository name, and message:

```bash
git init -b main
git add .
git commit -m "<message>"
git remote add origin https://github.com/<owner>/<repo>.git
git push -u origin main
```

Because the commands ran inside the plugin folder, the repository's page shows `.claude-plugin/`, `skills/`, and the remaining plugin files at the root.

**Setting visibility.** The repository has to be public before the listing goes live, so the developer confirms that it is.

**Submitting the plugin.** With a plugin that validates and sits in a public repository, the developer opens the developer portal at claude.ai/directory/manage, selects **Submit new**, and chooses **Plugin bundle**. Plan and role requirements determine who can submit to the directory, so the developer's account has to meet them.

**Submitting the server.** The plugin references a remote MCP server that the company operates, which calls for one more step: that server is submitted to the directory as a connector too.